**Our runners sit in their own Kubernetes namespace, away from the Agent Proxy. Surely broad rights inside that namespace are harmless?**

Namespace separation doesn't relax the rule. In a Kubernetes cluster that hosts Claude Code's self-hosted Agent Proxy (public beta), a runner, or the orchestrator, the identities sessions can use must not be able to read Secrets, exec into pods, or create, change, or delete resources. That holds in any namespace, the runners' own included. These identities must not hold cluster-wide roles either.

Review the runners' Kubernetes service account first, then the other identities within a session's reach: the runners' cloud identity, the proxy's cloud identity, and credentials in bundles or the secrets file.